**Q: Enterprise Admin Console, Claude Desktop on third-party clouds: what can I configure there?**

Five things can be set there: the inference method, MCP servers, plugins, users, and role-based access. The Enterprise Admin Console is an optional web console that Anthropic announced in beta on September 8, 2026, for admins who run Claude Desktop on third-party clouds. An admin whose organization uses Amazon Bedrock as its inference provider, for example, would set the inference method in the console, along with the MCP servers and plugins for the app, the users, and the access that goes with each role.